On a freshly provisioned admin machine, a developer for a crossword-publishing site has an encrypted dump and a key file, but nothing installed that opens them. She also notices that her files are named differently from those in the commands.

Database backups of self-hosted Claude Managed Agents are decrypted during a restore with the `age` encryption tool (https://age-encryption.org), version 1.4.0 or later. It needs the backup key that was created along with the backup. The restore commands use two stand-in names, shown in the decryption step whose output is piped to `pg_restore`:

```bash
age -d -i cma-backup.agekey cma_server-<old-version>.dump.age
```

She replaces `cma-backup.agekey` with the path of her real key and `cma_server-<old-version>.dump.age` with the path of her real backup, after installing a recent enough `age`.